**Q: I'd like a build-fixing agent that can't wander around the internet. Can Managed Agents lock down what it reaches?**

Yes. In Claude Managed Agents you can limit each environment to a list of allowed hosts, and requests to any host that isn't on the list are blocked. Anthropic's own example matches your case: for an agent that fixes broken builds, the list might contain just your git host and your package registry. How you apply the restriction depends on hosting. When you host the sandbox yourself (the place where the agent's code runs), you set the same limits in your own firewall. Limiting network access is one of the four security principles Anthropic designed Managed Agents around.